Fatima, a security engineer, finds that a developer added his whole home folder to the places Claude Code's sandboxed commands may write. She had believed the administrator's list was final.

For three keys it isn't. The Claude Code settings `allowedHttpHookUrls`, `sandbox.excludedCommands`, and `sandbox.filesystem.allowWrite` merge across scopes, so they also take entries from a developer's own settings. The HIPAA settings example README in the anthropics/claude-code repository says to treat the managed values as defaults, and notes that `allowManagedHooksOnly` is what decides which hooks run. A developer who widens `allowWrite` to their home directory lets a sandboxed command write shell startup files. The README's optional fix is to add files such as `~/.bashrc` and `~/.zshrc` to `sandbox.filesystem.denyWrite`, each with a matching `Edit` rule in `permissions.deny`. On Linux and WSL2, each listed path should be created before deployment, and shell files need real content.